Which role carries a forecast back to Claude after your code has run a weather tool? On the Claude Messages API it is `user`. If Claude's `tool_use` call had the `id` `toolu_01T1x1fJ34qAmk2tNTrN7Up6`, that same string goes into `tool_use_id`, next to the forecast text. The block that wraps both values has the type `tool_result`.

```json
{"role": "user", "content": [{"type": "tool_result", "tool_use_id": "toolu_01T1x1fJ34qAmk2tNTrN7Up6", "content": "Morning fog, then sun. High of 64°F, wind 15 mph."}]}
```